In Anthropic's testing, one model kept thinking at `medium` effort and higher even after being told to answer directly without deliberating. That model was Claude Fable 5.2, and the guidance for it is to skip such a prompt and choose a lower effort level. Prompting still has a place on Claude Sonnet 5.6, as a second step. A developer there starts with `low` effort and, if still less thinking is wanted, includes the prompt that was tested on Claude Sonnet 5.6.